**Ten questions to test an MCP server**

Ten complex, realistic questions are the means of testing whether LLMs can make effective use of a finished Model Context Protocol (MCP) server. Before writing them, the author lists the server's tools to learn what they can do, then explores the available data using only read-only operations. After writing them, the author solves every question personally so that the answers are verified. This process, carried out after the server is implemented, is Phase 4 (Create Evaluations) of mcp-builder, a skill in Anthropic's anthropics/skills repository on GitHub.